**Q: I assumed Claude in Slack just answers questions like a chatbot. Can it do real work?**

It can. Claude Tag, which brings Claude into Slack channels on Team and Enterprise plans, takes on whole tasks. You can ask it to reproduce a bug and open a pull request, turn a decision thread into a doc, or assemble the current state of a project. It also handles investigations. Asked why checkout is slow after a deploy, it might pull p99 latency from Datadog, diff that deploy against main, reproduce the slow query, and open a pull request with the fix. Reaching systems such as repositories depends on the connectors, plugins, and skills that an Owner or Claude Tag admin has configured.